**Four misconceptions about starting Claude Managed Agents sessions**

A session in Managed Agents is a stateful interaction with an agent, the stored and versioned definition of model, system prompt and tools. The examples use the TypeScript SDK.

**"A session request needs a long list of fields."** It needs two: `agent` and `environment_id`, the ID string of the environment. This call is complete:

```ts
await client.beta.sessions.create({ agent: agent.id, environment_id: environmentId });
```

**"The `agent` field is always a string."** A string such as `"agent_abc123"` is the shorthand, and it selects the latest version. Two object forms exist as well. `{type: "agent", id, version}` pins a version, and `{type: "agent_with_overrides", id, version?, ...}` adjusts the configuration for that one session.

**"Creating a session and giving it work always takes two requests."** The optional `initial_events` array merges them. Its events are sent at creation and processed in list order. Without the array, or with an empty one, the session registers as `idle` and starts no work. With a non-empty array it begins directly in `running`, so code that waits for an `idle` to `running` transition waits forever. Validation is all-or-nothing: one bad event means that no session is created. The events are also not echoed in the create response.

**"The toolset is all or nothing."** The `agent_toolset_20260401` entry in an agent's `tools` accepts per-tool settings in `configs`, alongside a `default_config`:

```ts
tools: [
  {
    type: "agent_toolset_20260401",
    default_config: { permission_policy: { type: "auto" } },
    configs: [
      { name: "web_fetch", enabled: false },
      { name: "web_search", enabled: false },
    ],
  },
]
```

Passed to `client.beta.agents.create()`, this definition disables `web_fetch` and `web_search`.